A manufacturer's inventory agent is always called from the company's data center, whose public addresses never change. The developer asks whether requests from anywhere else could be shut out.

The organization's IP allowlist fits: it limits the IP addresses that the organization's requests can come from, and an organization admin sets it up. Among the security settings for Claude Managed Agents (beta), it is optional. It is worth considering when two conditions hold: you use the first-party Claude API, and your organization's requests come from fixed public IP addresses that you control.

The risk is that addresses you miss can be locked out. Before asking the admin, the developer should collect every address that the organization sends requests from, including those used by teams other than his own.